After Omar reorganized his folders, his room booking tools disappeared from Claude Code. The tools come from an MCP server, a program that Claude Code starts to give Claude tools. He runs `claude mcp list` and gets a line that explains little:

```plaintext
rooms: uvx --from mcp[cli]==2.4.0 mcp run /path/to/server.py - ✘ Failed to connect — CONNECTION_CLOSED: Connection closed
```

`claude mcp list` reports that a server failed without saying what went wrong. The real error appears when Omar runs the server's start command himself, which is the part of his original `claude mcp add` command after the lone `--`:

```bash
uvx --from "mcp[cli]==2.4.0" mcp run /path/to/server.py
```

Since his Python file is no longer at that path, the output names the problem:

```plaintext
File not found: /path/to/server.py
```